Claude's subscription plans are Free, Pro, Max, Ultra, Team and Enterprise. They let subscribers authenticate using OAuth tokens or other methods, and only subscribers can use them. The usage included in these plans is designed to support ordinary use of native Anthropic applications, which include the Claude web, desktop and mobile applications and Claude Code.